**Briefing: What Connectors Add to the Operations Plugin**

*Main point.* The Operations plugin in Anthropic's anthropics/knowledge-work-plugins repository needs no integrations. All of its commands and skills work standalone from details the user provides. MCP connectors, which link the plugin to outside tools, are an optional addition that the README describes as "supercharged" use.

*Which tools help which task.*

| Task | Standalone input | Supercharged with |
|---|---|---|
| Vendor reviews | Provide details, upload proposals | Procurement, Knowledge base |
| Process documentation | Describe the process | Knowledge base (existing docs) |
| Change requests | Describe the change | ITSM, Project tracker |
| Capacity planning | Upload data, describe team | Project tracker (workload data) |
| Status reports | Provide updates manually | Project tracker, Chat, Calendar |
| Runbooks | Walk through the process | Knowledge base, ITSM |

*Example products.* Six integration categories appear in the README. ServiceNow and Zendesk represent ITSM (IT service management). Asana, Jira and monday.com are the project trackers, while Notion and Confluence are the knowledge bases. Slack and Teams stand for chat. Microsoft 365 is named twice, alongside Google Calendar for calendar and alongside Gmail for email. The plugin's CONNECTORS.md file holds the full list of supported integrations.

*A case in point.* The `/status-report` command shows both modes at work. It generates a status report for leadership that covers project updates, KPIs, risks and action items. Where tools are connected, it pulls updates from them; otherwise it can ask the user for input and build the report from those answers.